A 2.5x increase in closed won deals (deals that finish as sales) was reported for Ojas, an inside sales rep at Anthropic, in an article that Carl Johnson published on September 30, 2026. Johnson attributed the gain to where Ojas could put his attention: on "highly educated and ready customers who just needed help getting across the line." The increase was measured from the launch of Anthropic's Buying Agent, which holds conversations with prospective customers and runs on Claude Managed Agents (beta).